Most of a dog-walking marketplace's Claude traffic never touches an Opus model: it drafts visit updates for owners and sorts incoming messages. Lena assumes that preferential handling at peak times is an Opus-only matter and is about to drop the question from her architecture notes.

Her assumption is wrong. Service tiers, the legacy Claude API feature that includes Priority Tier (requests prioritized over all others), also cover three models from other families on the Messages API. They are Claude Fable 5 (`claude-fable-5`), Claude Sonnet 4.6 (`claude-sonnet-4-6`) and Claude Haiku 4.5 (`claude-haiku-4-5-20251001`). Whether the marketplace benefits depends on its contract, because Priority Tier needs an existing commitment, each commitment names a specific model version, and none are sold anymore. To see what a call received, Lena can read `service_tier` in the response's `usage` object.